Ambiguous language is one of the common causes that Anthropic's "The Complete Guide to Building Skills for Claude" names when a skill loads but Claude doesn't follow its instructions. The guide contrasts a vague line with an explicit checklist tied to a specific call:

```markdown
# Bad
Make sure to validate things properly

# Good
CRITICAL: Before calling create_project, verify:
- Project name is non-empty
- At least one team member assigned
- Start date is not in the past
```

The good version states when to check and which conditions must hold.